The "Returns" field in the tool spec template of Anthropic's single-agent-loop-kit describes what a tool hands back to the agent that called it. In `skill/templates/tool_spec.md` the line reads:

```markdown
**Returns:** the raw data the agent needs, not a summary.
```

The output is scoped to the data the agent needs, and it is passed along in raw form without being condensed into a summary by the tool.